**I'm a developer in our Anthropic organization and want a separate workspace for my side project. Can I create it myself?**

No. On Claude Platform, only organization admins can create workspaces, which are the divisions an organization uses to separate projects, environments, or teams. The organization developer role doesn't include that ability, and neither does the organization user role.

Ask an organization admin to create the workspace, and then ask to be added to it. Organization users and developers must be added to workspaces by an admin. Organization admins themselves need no such step, since they automatically receive Workspace Admin access to all workspaces.